Transcripts confirm that a new instruction in a fitness-plan assistant did its job: the redundant step it targeted has gone. Yet cost per case on the Claude API is the same as last week, and the developer suspects a broken dashboard.

The dashboard may well be right. A prompt edit can produce the intended behavior and still save nothing, because a standing directive adds its tokens to every request. One measured 650-character directive produced exactly the predicted behavior change and only tied on cost, since its per-request mass canceled the saving.

Behavior change and net saving are therefore separate checks. The developer should price the new instruction's tokens at the real cache-adjusted rate, the price that accounts for cached input, and subtract that from the value of the removed step. The instruction counts as a cost win only when the remainder is positive on the assistant's eval.